A museum's audio-guide backend is written in PHP and lives in a Google Cloud project. Its developer wants Claude to draft exhibit scripts through Vertex AI, so she tries instantiating the Vertex client class with `new`, and PHP refuses to let her call the constructor.

In the Anthropic PHP SDK, the Google Vertex AI client has a private constructor. Instances come from the static method `fromEnvironment()`. The client also depends on a separate Composer package, which has to be installed first:

```bash
composer require google/auth
```

She then creates the client with two named arguments, a region and a project ID:

```php
use Anthropic\Vertex;

$client = Vertex\Client::fromEnvironment(
    region: 'global',
    projectId: 'my-project-id',
);
```

Her own project's ID replaces `my-project-id`. The `use` line imports the `Anthropic\Vertex` namespace, which is why the class is written as `Vertex\Client`.